# The worker in self-hosted Claude Managed Agents

A worker is the process that runs tools such as `bash`. It polls an environment, and several session behaviors make sense once its position is clear.

**When no worker is polling.** Conversation does not depend on the worker, so Claude's replies still arrive. The session halts at the first tool call that requires a worker, and it reports no error. The halt is temporary: as soon as a worker runs the call, the session moves on. An operator who sees this pattern should confirm that a worker is polling that session's environment. A healthy worker doesn't rule out every stall, because a session also stalls when its memory stores fail to mount.

**What must run ahead of the worker.** The `cma-with-repositories` script clones the repositories that belong to a session. A sandbox image that you build yourself has to run the script before the worker. When a repository is absent, look first for a `session.error` event. A clone that was attempted and failed produces that event, and the event names the cause to fix. An absent repository with no such event points to the custom image and the script's place in it.

**How worker answers affect a limit.** The server ends a turn with `tool_use_limit_reached_error` when the primary thread reaches 500 replies in a row that called tools, with no answer from a worker or a client between them. An agent that calls only MCP tools can reach that count. The figure of 500 is fixed, and you can't change it. Sending a `user.message` continues the session.